A pregnancy that occurs during a clinical trial is not classed as an adverse event, yet some studies need unique considerations for that situation. This position is taken by FDA-Clinical-Protocol-Template.md, an asset of the clinical-trial-protocol skill in Anthropic's anthropics/healthcare GitHub repository. The template gives the topic its own heading, 8.3.9 Reporting of Pregnancy, to be filled in if applicable and marked not applicable otherwise.